**Q: lpm-skills: what is it, and who's behind it?**

lpm-skills is a community registry of skills for legal project management, and it comes from Scott Margetts / LegalOps Consulting. It is hosted on GitHub at `github.com/legalopsconsulting/lpm-skills`. You will meet the name in the Legal Builder Hub, the plugin in Anthropic's claude-for-legal repository that discovers and installs community legal skills, because lpm-skills is one of the plugin's default watched registries. It is pre-configured in the default allowlist alongside two registries from Lawvable. To search the watched registries for skills, run `/legal-builder-hub:registry-browser [query]`.